A bad citation slips through when it is reported as confirmed even though nobody could read the text behind it. For that reason a false positive is treated as a worse outcome than an admission that checking was impossible. The resulting instruction to Claude is to report "could not check" whenever the cited text is unavailable and never to report "confirmed". It is one of the citation-checking rules in the privilege-log-review skill of Anthropic's claude-for-legal litigation-legal plugin.